To have Claude Code rely on the operating system's certificates rather than its own bundled Mozilla CA set, choose the `system` source. Should that OS store hold no usable certificates at all, Claude Code falls back to the bundled set. For the opposite result, where only the shipped Mozilla certificates are trusted, choose `bundled`. Either word is exported as the value of `CLAUDE_CODE_CERT_STORE` before launching Claude Code:

```bash
# OS certificate store instead of the bundled set
export CLAUDE_CODE_CERT_STORE=system

# Bundled Mozilla CA set only
export CLAUDE_CODE_CERT_STORE=bundled
```